An on-call engineer needs to restart the front-door service of an agent deployment on a Tuesday afternoon while dozens of conversations are in progress. Her concern is that the restarted service will forget which running container holds which conversation.

The Kubernetes tier of the Claude Agent SDK hosting cookbook (anthropics/claude-cookbooks) keeps that knowledge outside the gateway, the service that routes requests to per-session agent pods. Redis stores a mapping from each session to its pod's IP address. Whenever a request arrives, the gateway looks up the session ID in Redis, finds the pod IP, and sends the traffic there. Redis persists to disk, so the mappings survive gateway restarts. When her gateway comes back up, it can look up the same session IDs and find the same pod IPs.